Hannah leads people operations at a logistics firm and wants to tell three colleagues what to bring when they ask Claude about pay. One is opening a new job, one holds a spreadsheet of salaries, and one is planning stock grants. The `/comp-analysis` skill in Anthropic's HR plugin accepts one kind of input for each.

Option A is a single-role analysis, a question such as "What should we pay a Senior Software Engineer in SF?" Option B is uploaded comp data, meaning a CSV file or pasted comp bands. Option C is equity modeling, with a request such as "Model a refresh grant of 10K shares over 4 years at a $50 stock price." Hannah can send the first colleague to A, the second to B and the third to C.